**Pinning a proxy for browser-based sign-in**

Some sign-in flows in Claude Desktop on 3P move the user out of the app and into the system browser. From there the browser's proxy settings decide the route, and they usually mirror the OS. The app's keys `egressProxyUrl` and `egressProxyPacUrl` do not govern those pages. Fixing a proxy for them takes either the device's network profile or a browser policy such as Chrome's or Edge's `ProxySettings`.